Two items in the `incident-investigate` checklist of Anthropic's claude-tag-oncall plugin concern where data comes from. "Sampling" notes that traces and some log indexes are sampled, and that error paths are often sampled at a higher rate than success paths, so ratios should not be computed across differently sampled sources. "Synthetic vs real traffic" says a synthetic check that fails from one probe location counts as a probe problem until a second location or a real-user signal agrees with it.